Set the token total generously and leave the pacing to the model: that is the recommended way to budget an agentic loop on the Claude API. Trying to mirror the countdown in client code can backfire. A client that resends the entire history and lowers the leftover figure on each request under-reports the budget, which makes the countdown drop too quickly and leads claude-fable-5-1 or another supported model to finish early. The field involved is `remaining` in `task_budget`, part of the task budgets beta (`task-budgets-2026-03-13`).